**Giving each user their own GitHub identity through the remote connector**

When several people share one GitHub personal access token, all of their Claude sessions act as the same identity. Claude Desktop on third-party inference avoids this when a script pulls a per-user fine-grained token from your secrets manager and prints it to stdout as a header:

```json
{"Authorization": "Bearer GITHUB_PAT"}
```

Here `GITHUB_PAT` stands for the real token. The script's path goes in the `headersHelper` field of the remote GitHub connector's `managedMcpServers` entry. The `headers` object in that entry holds values that aren't secret, so the token does not belong there.